A theme park operator's developer estimates the work for a twice-yearly review of Claude's Slack setup and budgets zero manual hours, assuming a script covers it all. The estimate needs a line for time in claude.ai.

The script uses the Claude Tag API (beta, Claude Enterprise organizations only) with an Enterprise Admin API key and the `read:claude_tag` scope. It lists workspaces and channels with inherited settings, then lists Bundles, which are named sets of access such as connectors and repositories, and each Bundle's targets.

Two checks belong in claude.ai. One is Bundle attachments other than channels and workspaces, such as Slack defaults (the organization-wide values) or a rule that covers many channels, because targets don't show them. The other, for an organization with a Slack Enterprise Grid, is workspaces that aren't set up, which the API doesn't list. Flagging policy violations comes after both checks.